**Stopping Claude Code from running things in the background**

*I set `CLAUDE_CODE_DISABLE_BACKGROUND_TASKS=1`. That means nothing runs in the background anymore, right?*

Not everything stops. In Claude Code, the value `1` has these effects:

- The `run_in_background` parameter is removed from the Bash, PowerShell, and subagent tools.
- The Ctrl+B shortcut and background runs of forked skills are turned off.
- Subagents, long MCP tool calls, and timed-out shell commands are no longer moved to the background automatically.

MCP tasks and the Monitor tool still run in the background. Background sessions have their own switch, so turning those off as well takes `CLAUDE_CODE_DISABLE_AGENT_VIEW` set to `1`:

```bash
export CLAUDE_CODE_DISABLE_BACKGROUND_TASKS=1
export CLAUDE_CODE_DISABLE_AGENT_VIEW=1
claude
```